# Decision Guide: Proceed or Stop at Report Assembly

Task 5 (Report Assembly) of the `initiating-coverage` skill, in the equity-research plugin of Anthropic's `financial-services` repository, assembles a final DOCX research report from the outputs of Tasks 1-4. These situations show what its instructions direct Claude to do.

**One of Tasks 1-4 has not been finished.** Stop at once and tell the user which tasks need completing. Placeholder content, substituted sections and a partial report are all prohibited, since a publication-ready report depends on having every input.

**The Task 2 financial model will not open, or lacks a piece.** The checklist expects a model that opens and holds 5 years of projections, Bull/Base/Bear scenarios, 20-30 rows of revenue by product and 15-20 rows of revenue by geography. A model with only a Base case fails verification, so the missing task is completed first.

**Thirty Task 4 charts exist, but no heatmap.** The count falls within the required 25-35, yet the check still fails. DCF (discounted cash flow) sensitivity as a heatmap is one of four mandatory charts. The other three are a stacked area chart of revenue by product, a stacked bar chart of revenue by geography, and a valuation football field. The files must open, and a chart index must exist.

**Inputs pass, and the writing is running long.** Keep writing in full. Skipping sections to save tokens and abbreviating them are both forbidden, and so is "For brevity, we'll summarize...".

**A detail already sits in the spreadsheet.** Extract it and write it into the report. "See financial model for details..." is banned, as is any reference to an external file used in place of its content. "This section would include..." and "Charts would be inserted here..." are banned too.